**Claude Code fast mode shows a connectivity error, but normal prompts work through our gateway. Why?**

All our Claude Code traffic goes through an LLM gateway, and the firewall blocks direct outbound connections. Inference is fine. Fast mode isn't. I thought everything went via the gateway?

Not everything does. Two checks bypass the gateway and call `api.anthropic.com` directly: the fast mode availability check and the WebFetch domain safety check. If your network blocks direct egress to `api.anthropic.com`, fast mode can report a connectivity error even though inference requests continue to succeed through the gateway. Those symptoms match yours, so look first at whether the developer's machine can reach that host, and don't assume the gateway's inference route is at fault.